The `indemnification` and `ip_ownership` columns belong to the "M&A Diligence — Standard" schema in Anthropic's claude-for-legal tabular-review skill, and both have the type `classify`. `indemnification` asks who indemnifies whom and for what, with the options `none`, `mutual`, `target_indemnifies`, `counterparty_indemnifies`, `ip_only` and `third_party_claims_only`. `ip_ownership` asks who owns intellectual property created or used under the agreement.

```yaml
    - id: ip_ownership
      label: "IP Ownership"
      type: classify
      options: [each_owns_own, target_owns_work_product, counterparty_owns_work_product, joint, license_only, silent]
```